**Q: I opened an Incognito chat in Claude to try a quick analysis with Claude Science, and it isn't working. Did I miss a setting?**

The type of chat is the cause. Claude Science doesn't work in Incognito chats, so start a chat that isn't Incognito and ask for your analysis there.

In that chat, Claude can write and run Python code, R code, and shell commands with Claude Science, in Anthropic's cloud by default or on compute you connect. If your analysis uses R in the cloud, it also needs **Use the internet while making files** (**Allow network egress** in some accounts) turned on.